**Q: We rely heavily on forms and notes in Planning Center. Does the Claude integration cover either of those?**

Both are covered in the Planning Center listing in the Claude marketplace. Four of its tools are named for forms: `people_forms`, `people_form_fields`, `people_form_submissions` and `people_form_submissions_create`. Three are named for notes: `people_notes`, `people_note_categories` and `people_notes_create`. Together they account for seven of the nineteen tools with the `people_` prefix. Each set has one tool whose name ends in `_create`, and those two are the only such names among the listing's 24 tools. What Claude can see is limited by the Planning Center permissions of the user who connected.